**Reference card: what comes back from each Claude Files API read call in TypeScript**

Three methods on `client.files` in the Claude API TypeScript SDK read from the Claude Files API, Anthropic's store for files referenced in Messages API requests. They differ in what they take and in what they hand back.

| Call | Argument | Result |
|---|---|---|
| `client.files.list()` | none needed | async iterable of file objects |
| `client.files.retrieveMetadata(fileId)` | file ID string | one file's metadata |
| `client.files.download(fileId)` | file ID string | response object holding the content |

**Shared fields.** The first two rows overlap. Objects yielded by `list()` and the object from `retrieveMetadata()` both include `filename` and `size_bytes`, and `size_bytes` is measured in bytes.

**Description or data.** `retrieveMetadata` tells a program about a file, while `download` delivers what is inside it. Code that only displays a name or size has no reason to fetch the content.

**Writing content to disk.** A download reaches the local file system in three moves:

1. Await `client.files.download(fileId)` to receive the response.
2. Build a Node.js `Buffer` from `await response.arrayBuffer()`.
3. Await `fs.promises.writeFile` with a path and that buffer.

```typescript
import Anthropic from "@anthropic-ai/sdk";
import fs from "fs";

const client = new Anthropic();
const fileId = "file_011CNha8iCJcU1wXNR6q4V8w";

const response = await client.files.download(fileId);
const content = Buffer.from(await response.arrayBuffer());
await fs.promises.writeFile("output.txt", content);
```

**Conditions.** These calls send no beta header and need `@anthropic-ai/sdk` 0.119.0 or later. The Files API is not available through Amazon Bedrock or Google Vertex AI.